A first-year teacher opens her chat between classes after asking Claude for leveled versions of a reading lesson. With only a few minutes free, she wants her own plan to be the first thing she sees, above the student handouts.

The `k12-lesson-differentiation` skill in Anthropic's `anthropics/k12-teacher-skills` repository accounts for this on its Word path, where every document is an editable Word file. It tells Claude to present all four Word documents to the teacher together: `teacher_plan.docx`, `worksheet_group_a.docx`, `worksheet_group_b.docx` and `worksheet_group_c.docx`. It also sets an order, with the teacher plan attached last.

The skill's reason is that chat surfaces stack newest-first. Whatever is attached last lands on top, so attaching the three worksheets first and the plan after them puts the plan at the head of the stack.